**`connector_previously_removed`**

`connector_previously_removed` is an error code in the Claude Platform's beta Connectors API, returned with HTTP status 400. It means that the organization enabled this connector at an earlier time and has since removed it. Only an owner working in claude.ai can enable the connector again, and doing so approves the Connector Request. The error's `details` field holds a `BetaConnectorPreviouslyRemovedErrorDetails` object:

```json
{"error_code": "connector_previously_removed"}
```